**Timeline: from ingest to detection in the fraud-detection skill**

The fraud-detection skill in Anthropic's anthropics/healthcare repository onboards each payer once, following LOAD-CLAIMS.md. The later part of that process runs in this order.

**During ingest.** Any other coverage known from the payer's COB/TPL file (coordination of benefits and third-party liability) goes into the existing `enrollment` table. Claude is told to add extra rows there that carry the other payer's `program` value, and not to build a `cob` table.

**Step 5, Load + validate.** Claude executes the converter that fills the canonical tables and follows it with `~/.claude/data/healthcare/fraud-detection/ingest/<payer>/validate.sql`. It then reports the counts and whatever validation failures turned up.

**Step 6, Hand off.** Claude prints the absolute path of the finished database, `~/.claude/data/healthcare/fraud-detection/data-cache/corpus.duckdb`. Control returns to the main skill, which picks up with `corpusDb=<that path>`.

**Detection.** The detectors attach two DuckDB files side by side, the public reference tables and the payer's corpus:

```sql
ATTACH '<dataRoot>/data-cache/reference/<q>/reference.duckdb' AS ref (READ_ONLY);
ATTACH '<dataRoot>/data-cache/corpus.duckdb'                  AS corpus;
```

The reference database receives the alias `ref` and is opened with the `READ_ONLY` option. The payer's claims receive the alias `corpus`, and that statement has no such option.